When work runs longer than expected, a team needs to know what to drop, so stretch items should be identified during planning. When an item failed to ship last sprint, the reason should be understood before the team commits to it again. These two recommendations, on stretch items and honest carryover, are tips from the `/sprint-planning` skill in the product-management plugin of Anthropic's anthropics/knowledge-work-plugins repository.